# How to get Claude to invoke a plugin skill on its own in Claude Code

A skill shipped in a Claude Code plugin can start in two ways: a person types its `/<plugin>:<skill>` command, or Claude invokes it in response to an ordinary request. Use these steps when the typed command works and plain requests never trigger the skill. Check the three causes in the order given.

1. **Look for `disable-model-invocation: true`.** A skill with this setting isn't invoked by Claude on its own. Anyone who began from the "Create your first plugin" guide should check for it, because the template skill there sets it. Delete the line from every skill that you want Claude to invoke by itself.

2. **Compare the description with real requests.** The second cause is a description that doesn't match how people ask for the task. Read the skill's description next to the prompts that failed to trigger it.

3. **Consider truncation.** The listing of skills has a character budget. With many skills installed, Claude Code shortens descriptions to fit it, and the shortened text can lose the keywords that Claude needs to match a request to the skill.

## Measure the result

Trying one prompt by hand tells you about that prompt only. To learn how often the skill triggers across realistic prompts, write an eval case with a `tool_used: Skill` grader and run it from your shell:

```shell
claude plugin eval
```

Run the eval again after each description change, so that every rewording gets its own measurement.